Daffy MCP is a plugin listed in the Claude marketplace, at claude.com/marketplace/plugins/daffy-mcp. Its listing sums it up in one line: "Check your Daffy fund, donations and charities". Daffy is described there as a donor-advised fund, meaning one account for all of a person's giving, and the plugin lets a member ask about that account from within Claude. The marketplace page carries an "Add to Claude" button.